**Starting a fresh coding task from a shortcut**

Ideas for her hobby app reach Lena while she is walking the dog. She wants a phone shortcut that takes her directly to the place where she can type a new coding request to Claude, without passing through a list first.

This link does it in the Claude mobile app on iOS or Android:

```
claude://code/new
```

It opens the new-session composer in the Code tab, where a new Claude Code session is set up. Four parameters can prefill it: `q` for the text, `mode` for the session mode, `repo` for a GitHub repository, and `branch` for a branch, which requires `repo`. All four are optional, so Lena's bare link is already complete. Any values she adds later must be URL-encoded, and her account needs Claude Code access.